**Code review question. A colleague passes a workspace header by hand even though we use Anthropic's client SDK. Redundant?**

It depends on the credential. The client SDK sends three kinds of header to the Claude API automatically: authentication, `anthropic-version` and `content-type`. It does not fill in `anthropic-workspace-id` for you. When the credential is a Developer API key scoped to the organization, that header is required and the developer has to supply it, so in that case your colleague's line must stay.

The value is the ID of the workspace the request runs in, for example:

```
anthropic-workspace-id: wrkspc_01AbCdEfGhJkLmNpQrStUvWx
```

Check how the project's key is scoped before approving any change that removes the header.